**On our older self-hosted Claude Managed Agents release, deleted sessions leave their volumes behind, and we sometimes dig files out of them. Will those survive an upgrade?**

They won't. Some earlier releases on Kubernetes keep the `/workspace` volumes of deleted sessions, which matches what you see. Upgrading from one of those releases deletes these leftover volumes permanently, so copy out every file you need before you begin.

The habit won't carry over either. In the current behavior, deleting a session also frees its volume, and the dispatcher that manages the sandbox pods usually does so within 20 minutes.